The volunteer who maintains a city museum's audio guide app would like Claude to write short exhibit introductions. He already knows what a good introduction looks like and has a scoring sheet, but he has never written a prompt and has nothing to revise.

He can have a first draft generated for him. The Claude Cookbook includes a metaprompt recipe, a prompt generator notebook meant for developers who have no first draft prompt. The file is `misc/metaprompt.ipynb` in the `anthropics/claude-cookbooks` GitHub repository, and it opens in Google Colab at this address:

```
https://colab.research.google.com/github/anthropics/claude-cookbooks/blob/main/misc/metaprompt.ipynb
```

This fills a real gap, because Anthropic's prompt engineering guidance for Claude assumes that a first draft exists, along with success criteria and ways to test against them. The prompt that the notebook generates becomes the draft he then tests and improves.